# Images in the Claude Messages API

Images appear in several places in the Claude Messages API schema: as content blocks, as captures from the computer toolset, and as positions in error reports.

As content, an image is an `ImageBlockParam`. That type is one of the two forms that `ContentBlockSourceContent` can take, the other being `TextBlockParam`.

Before the model observes an image, the server can transform it, and `ImageTransformationsParam` configures how. The object works as a set of condition-and-choice pairs. Each key is the name of a condition for which the server transforms images, and the value under that key picks the transformation to apply. A key that is left out retains its default behavior. Sending an empty object has the same effect as not sending the field at all.

The computer toolset offers a separate kind of scaling through its `zoom` member, which appears in a `tool_use` block with `name: "zoom"` and `toolset_name: "computer"`. Its input, `ComputerZoomInput`, requests a screenshot of a rectangular region, and the crop is enlarged to fill the image budget so that fine details become legible.

When images exceed the size limit of a request, the error details with the code `"image_dimensions_too_large"` identify them by position. The `paths` array lists each image over the limit in the order sent, with nested blocks counted. A path such as `messages.0.content.1` marks one position, and the longer `messages.0.content.1.content.0` marks an image inside a `tool_result` block.